**Matching an MCP App's body text to the Claude conversation**

Body text in an MCP App looks like part of the Claude conversation when its typeface and color come from the host. One `body` rule covers both properties. It needs Claude's style variables written onto `:root` first, which `applyHostStyleVariables` in the TypeScript SDK `@modelcontextprotocol/ext-apps` does. For rendering outside a host, the rule carries a system font stack and a light and dark color pair, `#141413` and `#faf9f5`, as fallbacks. The variables to reference are `--font-sans` for `font-family` and `--color-text-primary` for `color`.

```css
body {
  font-family: var(--font-sans, system-ui, sans-serif);
  color: var(--color-text-primary, light-dark(#141413, #faf9f5));
}
```